**Client-side tools in a customer service chatbot**

A client-side tool is a capability that a developer describes to Claude but runs in their own code. Claude asks for a tool by name and supplies the input, and the developer's function does the work. The Claude Cookbook recipe "Creating a customer service agent with client-side tools", published April 3, 2024, applies this pattern in Python on the Claude API, with the model `claude-opus-5-5`. Its chatbot looks up customer information, retrieves order details and cancels orders on the customer's behalf.

Three tools cover those jobs, and each takes one required string parameter:

- `get_customer_info` takes `customer_id` and returns the customer's name, email and phone number.
- `get_order_details` takes `order_id` and returns the order ID, product name, quantity, price and order status.
- `cancel_order` takes `order_id` and cancels that order.

Every tool carries a description with two parts, the action and the return value. The customer lookup reads: "Retrieves customer information based on their customer ID. Returns the customer's name, email, and phone number."

The handoff between Claude and the Python code is signalled by the response's `stop_reason` field. A value of `"tool_use"` means that Claude wants a tool run, so the program keeps working inside `while response.stop_reason == "tool_use":`. In the recipe's sample output, the final answer to the customer arrives with the stop reason `"end_turn"`.

The functions behind the tools hold hard-coded synthetic data, such as customer C1 (John Doe) and order O2 (Gadget B), because the recipe has no real records. In a real deployment, the same functions would talk to the actual customer database and order management system.